**Can /chronology in claude-for-legal pull anything from Relativity?**

Yes, provided a connector is available. In `--documents` mode, which builds a timeline from production documents and is the default for firm associates and paralegals, the `/chronology` skill in Anthropic's claude-for-legal repository has Claude read eDiscovery platform metadata by custodian and date range. The platforms it names are Everlaw, Relativity, DISCO and Aurora. The same mode also reads a Bates-range manifest or a production index, but only if you point it at one. These inputs come on top of the context loaded in either mode: the plugin's CLAUDE.md, any prior `chronology.md`, and files you provide in the session.